**`max_turns` in `run_tool_search_conversation`**

`run_tool_search_conversation` is the Python function that drives the conversation in the Claude Cookbook recipe "Tool search with embeddings" (November 24, 2025). Its `max_turns` parameter sets the maximum number of turns and defaults to 5. Each turn makes one call to Claude through `messages.create`, so an unchanged default allows at most 5 calls.

```python
def run_tool_search_conversation(user_message: str, max_turns: int = 5) -> None:
    messages = [{"role": "user", "content": user_message}]
    for turn in range(max_turns):
        ...
```